`invalid_request_error` is what the Claude API returns when a request leaves any `tool_use` block of a computer use batch without a `tool_result`. A batch is a response from `computer_toolset_20260801` holding several action blocks. An agent loop (the code that runs Claude's actions and sends back results) that reads only the first block will therefore fail on its next API call.